`SandboxNetworkConfig` is the type that holds network rules for the command sandbox in the Python Agent SDK. You supply it under the `network` key of `SandboxSettings`, the dictionary passed to `ClaudeAgentOptions(sandbox=...)`. Its settings govern sandboxed Bash commands, and they take effect when the parent dictionary has `enabled` set to `True`. The WebFetch tool is outside its reach, because WebFetch is controlled by permission rules.

```python
from claude_agent_sdk import ClaudeAgentOptions

options = ClaudeAgentOptions(
    sandbox={
        "enabled": True,
        "network": {"allowedDomains": ["example.com"]},
    }
)
```